A team that generated an API key in the AWS Console can give it to Anthropic's `ant` CLI in two ways: export `ANTHROPIC_AWS_API_KEY`, or pipe the key to `--aws-api-key-stdin`. A team without such a key relies on SigV4 signatures made from credentials in the AWS default chain, whether those come from a role, environment keys, SSO or `AWS_PROFILE`. Requests are directed to the AWS gateway, and neither team runs `ant auth login`. These are the authentication paths for Claude Platform on AWS, available in `ant` 1.42.0 and up (`ant apply` needs a newer release).